**Q: One of our engineers is getting a new laptop. How do we bring over their Claude Desktop data? I turned on `exportEnabled` and it did nothing.**

You can move a user's data in Claude Desktop on third-party (3P) to a new device in one of two ways: with an export or with a copy.

For the export, an administrator turns on export and import with two keys under `claudeAiImport`: `exportEnabled` and `enabled`. `exportEnabled` works only when `enabled` is on, so check that you set both. With `enabled`, users can import data, and with `exportEnabled` too, they can export their data to a zip file. That zip file isn't encrypted, so tell the user to keep it private and to delete every copy when they no longer need it.